Anthropic's work queue is where a self-hosted Claude Managed Agents sandbox gets its work. In an environment with `config.type: "self_hosted"`, you run a worker, a process that executes tools on your infrastructure, and that worker long-polls the queue to pick up work items. The direction of every connection is from your side outward. Anthropic never dials into your network, which is why the connectivity model is described as outbound-only.